An audiobook studio drafting crime-drama scripts notices that an occasional scene reads as if someone else wrote it. The developer suspects a different model but finds nothing in the session's events. The setup is self-hosted Claude Managed Agents on the `anthropic` provider.

Server-side model fallback can cause this. When a safety classifier declines a request, another Claude model can answer. It is on by default except for agents that pin a region. Anthropic picks the fallback model, which might be less capable than the agent's own, and no event reports the swap. To check, retrieve the session: if a fallback model wrote the latest reply, its ID appears in place of the agent's model.

To allow only the models that agents name, set `inference.model_fallback` to `false` and apply the change. Declined requests then end the turn with a refusal. Only `anthropic` accepts this setting.